**Q: I assumed hybrid search would need a paid Atlas tier. Can the free cluster run the Claude Cookbook's MongoDB Atlas example for Claude Managed Agents?**

Yes. The requirement is a server version, and any Atlas tier meets it. The example performs hybrid search (vector and full-text rankings fused together) with MongoDB's native `$rankFusion` stage, which needs MongoDB 8.0 or later. As of the cookbook's publication on June 22, 2026, every current Atlas cluster ran 8.0+, including the free M0 tier. The Python notebook still checks the version with its own helpers:

```python
version = server_version(coll)
assert supports_rank_fusion(version), (
    f"MongoDB {version} predates $rankFusion (needs 8.0+). Use an Atlas cluster (any tier) or a "
    f"self-hosted MongoDB 8.0+."
)
```

That assertion fails only when `MONGO_URI`, the connection string, points at an older self-hosted server.